`--bg`, long form `--background`, is the Claude Code command-line flag that starts a session directly in the background, where it runs without a terminal attached. Give the prompt as the positional argument:

```bash
claude --bg "investigate the flaky SettingsChangeDetector test"
```

Do not pass the prompt through `-p`. Claude Code rejects `--bg` together with `-p` or `--print` before it creates any session. The reason is that `--print` never starts the interactive session that `claude agents`, the research-preview agent view, attaches to.